The Anthropic Trust Center, at trust.anthropic.com, holds compliance artifacts that give details on Anthropic's API security controls, including API logging procedures. These artifacts are relevant to Claude Code because Claude Code is built on Anthropic's APIs. Consult them when you need specifics about the security controls of the APIs that Claude Code relies on.